**Q: We don't use an allowlist for models in Claude Code, but I want to keep everyone off one particular model. Do I have to build a full allowlist just to leave it out?**

No. Claude Code has a separate setting, `deniedModels`, that blocks specific models, and it works whether or not you have an `availableModels` allowlist. If you do have an allowlist, the block still applies to a model the allowlist permits. A blocked model is hidden from the `/model` picker, Claude Code rejects it as a selection, and the picker's Default option skips it too. The key is read only from managed settings, the settings your organization deploys, and it needs Claude Code v2.1.283 or later.